**Can I use a wildcard group for admins?**

*I'd like to give `admin` to all our ops groups with one pattern on our self-hosted Claude Managed Agents server. Any downside?*

Use exact group names for `admin`, as in this `roles` entry from an `auth.issuers` block:

```yaml
roles:
  - group: cma-admins
    role: admin
```

The reason is how far the role reaches. Besides seeing and changing everything, an administrator can start a session that uses the vault of any user. Granting `admin` therefore means trusting that group with every user's MCP tokens. Go through your ops groups one at a time, list by full name only those that deserve that trust, and map the others to `developer` or `user`.